**Someone told me Claude Fable 5.2 doubles every line of the bill compared with Claude Opus 5.5. True?**

For input and output tokens, yes; for prompt cache reads, no. Prices per million tokens, in USD:

| Token type | Claude Opus 5.5 | Claude Fable 5.2 |
|---|---|---|
| Input | $4 | $8 |
| Output | $20 | $40 |
| Prompt cache read | $0.20 | $0.20 |

A request with one million input tokens and one million output tokens therefore goes from $24 to $48. The $0.20 cache read price holds for these two models, not for all models: cache read pricing differs by model, and Claude Mythos 5.1, for instance, charges $0.25.